A designer is sketching the staff portal for a sporting-goods shop and asks how many kinds of display, beyond chat text, the assistant can request. The Managed Agents merchant agent in the anthropics/commerce-agents repository has four presentation tools: `present_metrics`, `present_digest`, `present_change_preview` and `present_suggestions`.

They are custom tools, which means the business's portal executes them; they do not come from the `merchant` MCP server that supplies the merchant tools. A call reaches the portal as an `agent.custom_tool_use` event, and the portal renders it and answers with a `user.custom_tool_result`. On this path the model uses `present_change_preview` to preview a staged change, and the operator answers on that preview card when `apply_change` pauses for confirmation.